While copying an example from an official Zoom guide, Amara notices that it passes an identifier for the embedded web panel, yet the type definitions have no such field. She wonders which to follow.

The Layers API reference in the partner-built Zoom plugin, part of Anthropic's knowledge-work-plugins repository, flags this as a documentation inconsistency. The official Zoom guides show a `webviewId` parameter in examples, but the TypeDoc type definition (v0.16.36) for `drawWebView` does not include it. For `clearWebView()`, TypeDoc v0.16.36 shows no parameters, while guide examples show `{ webviewId: "xxx" }`, which the reference says may be outdated. Since there is only one webview per app, it says the parameter may be vestigial and advises omitting it if in doubt. Amara writes:

```javascript
await zoomSdk.drawWebView({
  x: 0,
  y: 480,
  width: 1280,
  height: 240,
  zIndex: 2
});

await zoomSdk.clearWebView();
```